**No extra blocks beside tool results**

Adding a top-level `text` block next to a `tool_result` block in the same user message breaks an MCP rule for servers. After the model requests tools, that message may hold tool results and nothing else. Text can still appear nested inside a result:

```json
{
  "type": "tool_result",
  "toolUseId": "call_abc123",
  "content": [
    { "type": "text", "text": "Weather in Paris: 18°C, partly cloudy" }
  ]
}
```

The Model Context Protocol sets this as a MUST for servers replying to `stopReason: "toolUse"` in Sampling, its feature for server-requested model completions, which version `2026-07-28` deprecates.